**Exit and background commands in Claude Code 2.1.300**

Exit in Claude Code was changed on October 14, 2026, in version 2.1.300, to deal with background commands that do not stop when asked. Any background command still running 1.5 seconds after being asked to stop is force-killed. Before this version, such commands could be left running when Claude Code was in fullscreen mode.